**Q: Our approval flow answers permission prompts through a separate channel, outside the `canUseTool` callback. How do we match answers to requests and stop the TypeScript Agent SDK from replying on its own?**

Two additions in version 0.3.199 of the Claude Agent SDK for TypeScript cover this case. First, the options passed to the `canUseTool` permission callback gained a `requestId`. Use it to correlate an out-of-band permission response, one delivered outside the callback, with the request that it answers.

Second, the callback gained support for returning `null`. A `null` return suppresses the control response that the SDK would otherwise send automatically. Together, these let your callback record the `requestId`, return `null`, and leave the answer to your separate channel. Both features need version 0.3.199 or later.